**How Resumable Messages bills a turn**

Resumable Messages (beta, header `resumption-2026-10-08`) lets one Claude turn extend across more than one request, and its pricing determines how those requests are billed. A turn can include its first request, requests that resume it with a resumption token, and retries. The API bills each retry that it serves. A served retry also generates new output and can run server tools again. These effects apply when a developer resends a resuming request with the same token after a 429 error, a 5xx error or a stream `error` event.